The gym where a rural district holds its in-service days has unreliable Wi-Fi. Hana, who is leading the AI session there, has been taking screenshots of each slide as a backup, and she also wants some pages on paper for the tables.

The Download menu in the lesson "Deck and facilitator guide" handles both needs. That lesson belongs to the Claude Academy course "AI Fluency for pK-12: Train the Trainer," and its Download menu saves the deck (the workshop slides) and the facilitator guide (key points and activity setup per slide) as either a PDF or an HTML file. With a saved copy, Hana can present offline or print handouts. She downloads the files ahead of time, while she still has a connection, and brings them to the gym.